**Four questions from a new Claude Enterprise administrator**

An administrator taking over spend management asked a colleague about the Spend Limits API, the interface that Claude Enterprise organizations use to read and set member spend caps with an Enterprise Admin API key. Claude Console organizations do not have access to it.

*"Finance wants a higher default for everyone in one seat tier. Which endpoint does that?"*

None does. The API writes only per-user overrides, which are caps attached to a single member. Defaults for a seat tier, a group or the whole organization are configured in claude.ai Organization settings.

*"So if I delete someone's override, do they drop to zero?"*

They return to the cap they inherit, which comes from their group, their seat tier or the organization default. The case to watch is an organization with no default at any of those levels. There, calling `DELETE /v1/organizations/spend_limits/{spend_limit_id}` leaves the member unlimited.

*"A member asked for more budget, and I posted a new cap for him. Why is his request still pending?"*

`POST /v1/organizations/spend_limits` changes the override and does nothing to the increase request. The call that handles both at once is `POST /v1/organizations/spend_limit_increase_requests/{id}/approve`, which resolves the request and writes the override together. Both calls need the `write:spend_limits` scope.

*"Someone who uses Claude daily shows `period_to_date_spend` of `"0"`. Is that a sign she spent nothing?"*

It might not be. When the spend reading is temporarily unavailable, the field comes back as `"0"` and the request does not fail. The value is informational, so a single `"0"` should not be taken as proof that the member is idle.